**FAQ: which Claude workspace will Terraform act in?**

These answers cover Anthropic's Terraform provider on the Claude API.

**Can I create a workspace and fill it with Managed Agents resources in the same apply?**
No. Authentication happens ahead of planning, and the credential decides the workspace. The workspace that receives the default provider block's Managed Agents resources therefore has to exist already when you plan.

**What do I do instead?**
Split the work across two configurations. Configuration one creates the workspace along with a federation rule for it, which lets a workload exchange its identity token for a short-lived access token. Configuration two runs with a credential for that workspace and manages the Managed Agents resources.

**How do I catch a credential that points at the wrong workspace?**
Put `workspace_id` in the provider block of configuration two. If the credential acts in some other workspace, the provider stops.

**Does the credential always pick the workspace?**
There is an exception. With a personal key or a service account key that is scoped to the organization, the `workspace_id` argument selects the workspace, and the credential doesn't.

**My workspace already exists. Can organization resources and Managed Agents resources share a configuration?**
Yes, with two provider blocks, each holding only the access it needs. The unaliased default block uses a workspace credential. A second block has an alias, and its `profile` argument names the organization-level profile.

**May that second block set `workspace_id` too?**
It can't. The aliased organization block doesn't accept `workspace_id`.